**Q: iTerm2 plus tmux, no `-CC`, fullscreen rendering on, options set. The Claude Code mod still shows text where the picture should be. What else can I check?**

Check the window size. Inside iTerm2, a mod's `Image` element draws in tmux only when the tmux window is no bigger than the iTerm2 window. Run this in the tmux window in question:

```bash
tmux display-message -p '#{window_bigger}'
```

An output of `1` means the tmux window is too big. Make it fit, then restart Claude Code. If size isn't the problem, go over the remaining requirements: `CLAUDE_CODE_ALT_SCREEN_FULL_REPAINT` unset, iTerm2 3.5 or later, tmux 3.3 or later, Claude Code v2.1.310 or later, a tmux pane and not a popup, and a mod that passes `png` or `rgba` bytes.